Help-center articles and support scripts need to describe pages that the developer doesn't host when an app bills Claude usage to a customer's own Claude organization. The customer gives approval, chooses any monthly cap, and disconnects the app on Anthropic's pages, and emails about the connection arrive from Anthropic. Because these actions take place outside the product, engineering should design around events that the app can't see. This division of work applies to Linked billing, a Claude API feature that is in beta.